Six checks cover a SaaS app that connects to Zoom with per-user OAuth. One confirms that users can get through authorization. Two concern tokens in normal use: encrypted storage in the database and automatic refresh before expiration. Another verifies successful meeting creation via the API. The last two address edge cases, namely handling of the deauthorization webhook and handling of an expired refresh token. Together they make up the testing checklist of the SaaS OAuth guide in the partner-built Zoom plugin, kept in Anthropic's knowledge-work-plugins repository.